**Failing loud in an eval runner**

Failing loud is the behavior an eval runner for a Claude application should show when a required field is missing on a successful case. The runner, which executes the application on each input and records the results, raises an error and does not write the row. For example, if `usage` is a required field and a case succeeds without it, the run surfaces an error at that point. A default value that quietly fills the gap would produce a row that looks like a measurement but is not one.